**Announcing a directory change without stopping it**

When Claude runs `cd` in Claude Code, the hook for that directory change can tell you about it but has no power to refuse it. The hook may return a `systemMessage`, which pops up briefly in the terminal during interactive sessions; an SDK client won't find it in the message stream. It may also return `watchPaths` to update the files being watched. Setting `continue` has no effect, since Claude Code throws that field away for this event. These limits describe `CwdChanged`, a hook event without decision control.